**What to expect on screen after asking for a deploy and a note**

Expect a release note draft and a report of how the deploy went. Both usually turn up in the agent's messages when you run the Python program from the Claude Managed Agents (beta) async tools tutorial, which requests the note while a `deploy` custom tool runs in the background. Below those messages sits a closing status line that gives the session's stop reason. It begins with `Session idle:`.